**Q: How do I put a number on what our client-side compaction costs under preserved thinking before deciding to rewrite it?**

Run your eval on the unchanged harness with `drop_block` set in the eval runner's configuration, never in production code. On models with preserved thinking, such as Claude Opus 5.5, that setting drops the `thinking` blocks invalidated by edited history. Record `input_transformations` per response, join it to each conversation's score and token usage, and compare with your existing score. The result shows what keeping the scheme costs, and a rewrite may turn out to be unnecessary, so record the decision. If you later try the append-only form of the `compact-2026-09-04` beta (on-demand compaction), measure it the same way, with this run as the before number.